**Is the work finished once the Owner revokes your previous CA?**

On Helm, not yet. If you gave a Claude Enterprise MCP tunnel your own certificate authority (CA) and its key, every cluster still holds a Secret for the CA that was just revoked. Look up the Secret name in your records and remove it cluster by cluster. Leave the `mcp-tunnel` Secret untouched, along with the Secret that the `certificates.caSecret` value points to. "Replace your own CA" calls this final step "Delete the old CA's Secret on Helm".